`between_tools` and `disabled` are the two `thinking.type` values that turn off thinking on the Claude Messages API, and they belong to different models. Claude Sonnet 5.5 uses `between_tools`. Claude Opus 5 and Claude Haiku 5.5 use `disabled`. The three models have one limit in common: thinking can be turned off only when effort is `high` or lower.

```python
thinking={"type": "between_tools"}  # claude-sonnet-5-5
thinking={"type": "disabled"}       # claude-opus-5, claude-haiku-5-5
```